**Protected paths reached through a symlink in Claude Code**

Protected paths in Claude Code have a defined write outcome for each permission mode. That outcome also applies to a write that passes through a symlink and resolves to a protected path that the requested path doesn't name. One exception exists: where a protected-path write would be routed to the classifier, the reviewer that evaluates actions in place of the user in auto mode, the symlinked write prompts the user instead.